**Can a self-hosted worker run with memory switched off?**

Yes, and it is appropriate in one case: none of the Claude Managed Agents (beta) sessions that the worker serves ever attach a memory store. On any other worker the result is a mismatch, because stores are not downloaded or synced, yet the agent's system prompt still says they are there. The switch is a special value of the `EnvironmentWorker` sync interval: `None` for Python's `memory_sync_interval`, `null` for TypeScript's `memorySyncIntervalMs`, or a negative duration for Go's `MemorySyncInterval`.

```typescript
new EnvironmentWorker({ client, environmentId, environmentKey, workdir: "/workspace", memorySyncIntervalMs: null })
```